A feature in the Claude Office add-in can be unavailable on a document that no rule matches, because the add-in has not yet read that document's label or could not read it. This happens to any feature named in an `access_policies` statement whose resource type is `open_file`: it is held off until the label is read and stays off when reading fails. Any slug may use that type, and any slug may also appear in a resource-less statement. The other type, `uploaded_file`, is narrower and gets evaluated solely for the `file.upload` action.